By late afternoon, Marcus, a freelance web developer, has published several mockup pages in one long Claude Code session and has lost track of which ones still listen for his feedback. Each page is an artifact, a live web page on claude.ai, and Claude Code v2.1.228 or later watches an artifact for comments after the session publishes it. To see the artifacts his session is watching, he runs:

```text
/tasks
```

The watches that Claude Code started on its own are grouped under the **System tasks** row, so he presses `Enter` on that row to list them. From `/tasks` he can also stop one of these tasks, which stops Claude from replying on that artifact; publishing the artifact again doesn't start replies again.